# Worked example: controlling and briefing a model switch

An application built on the TypeScript Agent SDK changes models through `set_model` requests. Its developer wants to veto some switches and give the incoming model a note.

The first attempt at a `PreModelSwitch` hook returns `permissionDecision: "ask"`, and every switch is refused. Asking the user to confirm works only for `/model` in an interactive session, while all other surfaces, including `set_model`, read `"ask"` as a refusal. The hook therefore decides by itself, using `"allow"` to proceed or `"deny"` to cancel. `permitted` is the application's own boolean.

```typescript
return {
  hookSpecificOutput: {
    hookEventName: "PreModelSwitch",
    permissionDecision: permitted ? "allow" : "deny",
    permissionDecisionReason: "Checked against the app's model list.",
  },
};
```

The note belongs in a `PostModelSwitch` hook, which fires after the session's model changes. Its `additionalContext` reaches the model together with the next request that the new model serves.

```typescript
return {
  hookSpecificOutput: {
    hookEventName: "PostModelSwitch",
    additionalContext: "Tests currently fail in the parser module.",
  },
};
```

To add context at other moments, the developer can use the same optional string elsewhere. It is the only event-specific field for `Setup`, `SubagentStart`, `SubagentStop`, `Stop`, `Notification`, `UserPromptExpansion`, `PostToolBatch` and `PostToolUseFailure`. `PermissionDenied` lacks it and takes just an optional `retry` boolean. `SessionStart` offers it along with `initialUserMessage`, `sessionTitle`, the string array `watchPaths` and `reloadSkills`, which re-scans skill and command directories after SessionStart hooks complete so that hook-installed skills work in the same session.